# Timeline: Claude for Teachers, July 2026 to July 2028

Claude for Teachers is Anthropic's free offering of Claude for K-12 education in the United States. Its dates, as Anthropic set them out on August 28, 2026, run as follows.

**July 2026.** Anthropic introduced Claude for Teachers for verified U.S. K-12 educators, who received premium Claude capabilities at no charge. Among those capabilities were teaching skills grounded in learning science and a direct connection to the academic standards of all 50 states, with high-quality curricula mapped to the standards.

**August 28, 2026.** The product opened to U.S. K-12 schools and districts as a free Enterprise offering. Anthropic announced back-to-school additions the same day:

- Two new teaching skills arrived, both co-developed with Learning Commons. They are called Lesson preparation and Check for understanding. With Lesson preparation, Claude helps a teacher plan for the key moments of an upcoming lesson.
- Claude for K-12 Academy was updated. The Academy provides free AI fluency content for K-12 teachers, coaches, and district teams, and that content includes courses, guides, and classroom workflows.

**Fall 2026.** Anthropic said it would pilot an evaluation of Claude for Teachers in the Detroit Public Schools Community District during this season. The stated plan was to work closely with teachers and study the impact on educator wellbeing and practice.

**July 30, 2028.** Qualifying organizations can use Claude for Teachers free of charge through this date.